**Writing a config table of tool names per model. What goes in the Claude Opus 4.8 row for desktop control and web control?**

Three identifiers belong in the Claude Opus 4.8 row:

| Purpose | Identifier | Kind |
|---|---|---|
| Computer use | `computer_toolset_20260801` | toolset |
| Computer use | `computer_20251124` | tool version |
| Tasks inside webpages | `browser_toolset_20260801` | browser use tool |

Computer use is supported on Claude Opus 4.8 through either of the first two: the `computer_toolset_20260801` toolset or the `computer_20251124` tool version. The third entry is the browser use tool, which the model supports for tasks that take place inside webpages.